Recording a terminal tutorial, a technical writer wants Claude Code's interface without colors. She added `NO_COLOR` to the `env` block of her `~/.claude/settings.json`, restarted, and found the interface as colorful as before.

The `env` setting defines environment variables for Claude Code sessions and the subprocesses they start, but two variables are special. `NO_COLOR` and `FORCE_COLOR` set there reach only subprocesses, such as the commands Claude Code runs. They leave Claude Code's own interface colors alone.

For her recording, she needs to set `NO_COLOR` in her shell first and then launch `claude` from that shell. The same applies to anyone using `FORCE_COLOR` to change the interface. The `env` entry remains the right place when the goal is to affect only the tools Claude Code starts.